An IT helpdesk agent has grown a long list of tools, and its maintainer has been deleting rarely used ones by hand to keep requests small. On the Claude API, she can instead defer tool definitions behind tool search. The Claude Cookbook notebook "Cost Optimization on the Claude API" (August 9, 2026) does it in Python:

```python
deferred = [tool_search] + [
    ({**t, "defer_loading": True} if t["name"] not in always_on else t) for t in TOOLS
]
```

Here `tool_search` holds the tool search tool's definition and comes first, `TOOLS` is the regular tool list, and `always_on` names the tools left unchanged. Every other tool gets `"defer_loading": True`. She should test the change on her own eval. In the notebook's claims eval on Sonnet at medium effort with caching, deferral scored 8/10 and 9/10 at $543 and $537 per 10k tasks, against 10/10 at about $500 without it.